`/v1/user_profiles` is the Claude API path for user profiles, which tell Anthropic which of your end customers each API request is for. They launched on October 20, 2026, supported in the SDK and the `ant` CLI. For operators of platforms or gateways and for resellers of API access, a safety enforcement action can then apply to one end customer instead of the whole organization. One day later, on October 21, 2026, profiles gained `enforcement_status` and `enforcement_actions`, fields that show whether Anthropic has restricted or banned that customer.